**Where can a conversation be compacted with its recent thinking kept valid?**

Nine Claude models support this: claude-opus-5-6 and claude-opus-5-5, claude-sonnet-5-6 and claude-sonnet-5-5, claude-haiku-5-5, claude-fable-5-2 and claude-fable-5-1, and claude-mythos-5-2 and claude-mythos-5-1. Five platforms offer it, each with beta status: Microsoft Foundry, Claude Models on Google Cloud (Google managed), Claude Platform on AWS, Amazon Bedrock and the Claude API. The capability is compaction with preserved thinking, and the beta header it uses is `compact-2026-09-04`.